Sixty requests per minute is the allowance that a Claude Enterprise organization has for all of its Plugins API writes together: requests that create, change, or delete something draw on one shared per-organization limit. A script that uploads new Plugins while another deletes old ones therefore shares those 60 requests. The upload call in question is Create Plugin, `POST /v1/organizations/plugins`, and it must be authenticated with an Admin API key that holds the `write:plugins` scope.